A startup advisor hears a founder insist that careful review by lawyers and risk staff always drags an AI launch out. She looks for a case where it went the other way. Qonto, a financial institution serving European businesses, provides one in Anthropic's case study. Its AI agent project started in November 2025, and the first agent was released six weeks later with several thousand beta customers. Sophie Cornay, Business Unit Manager of Qonto's AI Lab, credited that speed partly to Qonto's legal, risk and security teams co-building the solution. The agents, whose most complex work runs on Claude through Amazon Bedrock, operate inside customers' bank accounts, and the case study says that none of the rigor around compliance and model evaluation slowed the build.